**Remote session messages, Compliance API: what's the default order, and how do I get past the first page?**

`GET /v1/compliance/apps/sessions/remote/{claude_remote_session_id}/messages` sorts oldest first (`order=asc`) unless you send `order=desc`, which reverses it. The `limit` parameter sets the most messages per page; it accepts 1 to 1000 and defaults to 100. Each response carries a `next_page` token, which you send back as the `page` query parameter:

```
GET /v1/compliance/apps/sessions/remote/{claude_remote_session_id}/messages?limit=1000&page={next_page}
```

Stop only when `next_page` is null. The token is opaque and its format may change without notice, so pass it along untouched and never parse it.